Anthropic's Enterprise Frontier Safeguards (EFS, beta) application in the Verification Portal collects identity, legal, and financial details. You supply a government ID and a selfie unless your identity is already verified in the portal. Legal provides the legal name and addresses, the registration country, number, and date, and the majority owner with any ownership record. Finance provides at least one publicly available figure with its source: revenue, valuation, funding raised, or number of employees. Public bodies and universities can skip some items. Since other teams hold most answers, request them early.